A Claude Code CLI user who wants Claude to control Mac apps but finds no server for it in the MCP list has a fixed set of things to verify. Feature-flag fetching must be switched on. The operating system, subscription plan, sign-in method and session type must each qualify: macOS 14 or newer, a plan with computer use, a claude.ai login, and interactive mode. Team and Enterprise accounts (public beta) add two checks, version v2.1.336 or newer and Owner approval. This is the checklist for a `computer-use` server missing from `/mcp`.